**Q: We're one plant in one timezone. During Claude for Manufacturing setup, can't Claude just ask for our timezone once and move on?**

No. Part 1 of the onboarding time interview, defined in `time-config.md`, has Claude ask about clocks per data source, meaning each source in the export folder and each live connector. Different systems record time differently, and a plant person will usually not have thought about it, so Claude is told to ask concretely instead of abstractly. Each data source gets two questions:

1. What timezone are this system's timestamps in?
2. Does the timestamp carry its zone, or is it bare?

Both answers are recorded separately for every data source.